An associate reviewing a filled-in deck sees a neat grid of numbers and wonders whether it is a real grid or just carefully spaced typing. She wants a quick way to tell.

Anthropic's financial-services repository on GitHub contains a pitch-deck skill, part of the Pitch Agent plugin, that gives a recognition test for this: "If you're typing `|` characters or relying on spaces/tabs to create columns, you're creating text, not a table." The test looks at how the columns were made, not at how they happen to appear.

The skill also makes checking mandatory. It instructs Claude, after creating any table, to verify that the result is an actual table object. The verification methods are in one of the skill's reference files, `reference/xml-reference.md`, which covers PowerPoint XML patterns for tables, shapes and arrows.